An engineer at a furniture manufacturer supplied the server certificate for the Claude Enterprise MCP tunnel behind a parts-lookup tool. He is about to change its certificate authority (CA), and he sees a problem ahead: two CAs will be listed on the tunnel, and his sticky note saying "the older one" won't tell an Owner which to revoke.

The old CA's SHA-256 fingerprint identifies it, and recording that value is the first step of the replacement. The file to use is the `ca.crt` of the CA that signed the `tls.crt` currently deployed. From the directory that holds this `ca.crt`, he runs:

```bash
openssl x509 -in ca.crt -noout -fingerprint -sha256 | cut -d= -f2 | tr -d : | tr A-F a-f
```

The output is lowercase with no colons. He saves it for the last step, when an Owner revokes the CA with that fingerprint under **Certificates**.